**What `managed-agents-2026-04-01` covers**

A developer who sees the beta header value `managed-agents-2026-04-01` is looking at the header for Claude Managed Agents. The beta is available on the Claude API, on Amazon Bedrock, on Claude Platform on AWS, and on Claude Models on Google Cloud (Anthropic managed). Among the features under this header is the ability to connect Model Context Protocol (MCP) servers to an agent, known as the MCP connector.